**Q: Can a mod restyle or replace the permission prompt in Claude Code? I saw extra content sitting on top of one in my terminal.**

The permission prompt itself appears as Claude Code draws it. What you saw above it may have come from a mod, which is a plugin that runs code inside Claude Code and can draw in the interface. In the terminal, on Claude Code v2.1.333 or later, a mod can draw above the permission prompt by using the `Ask` render site. To check whether one of the mods you installed is responsible, start a session with `claude --safe-mode`, which turns off users' mods.